To send an application to production on Vercel while working in Claude Code, a developer with the Vercel plugin installed runs a single slash command:

```
/deploy
```

The target of this command is production. Saying "deploy my app to Vercel" in plain language is another way the plugin lets a user trigger its deployment capability.